**`anthropic_federation_rule_workspace` after an outside disable**

An `anthropic_federation_rule_workspace` resource in the Anthropic Terraform provider enables a federation rule in the workspace that it names. If someone disables the rule in that workspace outside Terraform, the next `terraform plan` shows the change, and the next `terraform apply` enables the rule there again. While the rule's `applies_to_all_workspaces` is `true`, these changes only edit its `workspace_ids` list, because the rule is enabled in every workspace anyway.